A school office administrator, Devon, has an attendance spreadsheet in Google Sheets that needs reorganizing. He has no scripting experience and wants to know what he would have to supply for Claude to get it done.

With the Autosheet plugin from the Claude marketplace, he supplies two things: a prompt written in plain language, and either the URL or the ID of the Google Sheet. He might write, "Reorganize this attendance data into one sheet per class," and paste the link.

Autosheet then launches an agent on that spreadsheet. The agent works in a sequence: it inspects the spreadsheet, plans the steps, performs the work and reports back. The result is returned to Devon at the end. Because the agent inspects and plans for itself, his prompt only has to describe what he needs.